The Protocol Completion Menu of the clinical-trial-protocol-skill (anthropics/life-sciences) appears after Step 4 and offers three choices. Option 1, "Review Protocol in Artifact", pauses so the user can open the section files, then waits for further instruction. Option 2, "Concatenate Final Protocol (Step 5)", runs Step 5 by following `references/05-concatenate-protocol.md` and continues to the Final Summary. Option 3, "Exit and Review Later", displays "✓ Protocol sections saved. You can resume with Step 5 anytime to concatenate." and exits.